**How do I print only the Claude Enterprise groups that my Python admin tool is allowed to edit?**

List all the groups and check each one's `source_type`:

```python
client = anthropic.Anthropic()

groups = client.beta.organization.rbac_groups.list(limit=20)

for group in groups:
    if group.source_type == "direct":
        print(f"{group.id}: {group.name}")
```

The method sits under `client.beta` and calls `GET /v1/organizations/rbac_groups`, which requires an Enterprise Admin API key with the `read:rbac_groups` scope. Results include both kinds of group. A `direct` group, created in claude.ai organization settings or through the API, can be modified. A `scim` group is managed by your identity provider, and attempts to rename it, delete it or change its members return 400.